Curious after hearing a term on the radio, a bus driver asks Claude to explain a kind of retirement account. She describes nothing about her own money. The discernment-nudge skill in Anthropic's anthropics/skills repository tells Claude to leave its nudge (2-3 closing follow-up questions) off purely educational explanations, since the user is building understanding rather than making a decision. The exemption includes definitional and comparison questions, even in finance, health or law, as long as the user hasn't described their own situation or asked what they should do. In the skill's example, explaining what a Roth IRA is isn't advice, while "which one should I open?" is. One condition remains: if the explanation ends with a recommendation, that recommendation can merit a nudge even though the explanation didn't.